**A teammate archived a managed agent in the Console**

Someone archives an agent in the Claude Console while its file still lives in your repository. On the next sync the CLI notices the outside change, prints `This plan cannot be applied:` with an explanation, and quits with `refusing to apply`. Editing or deleting a Claude API resource away from its file triggers the same stop. When the files should prevail, so that the edit is overwritten or a replacement is created, rerun `ant apply` (`ant` CLI 1.30.0 and later) with `--force`.